**My understanding was that attaching an Agent Skill dumps all its files into Claude's context at the start. Is that wrong?**

It is. Agent Skills use progressive disclosure, which means Claude loads information in stages as needed rather than consuming context upfront. The filesystem-based design makes this possible, because a Skill's files can stay in its directory until they are wanted.

A Skill can contain three types of content, each loaded at a different time. Level 1, the metadata, is the only one that is always loaded. Level 2, the instructions in `SKILL.md`, loads when the Skill is triggered. Level 3, bundled resources and code, is loaded as needed. At the start, then, the metadata alone is present.